**Runbook: a Claude Managed Agents session is waiting for approval**

Use these steps when a session under the `auto` permission policy has paused on a tool call.

**Background.** Claude Managed Agents permission policies gained `auto` on September 10, 2026. Under it, the server evaluates each agent tool call or MCP tool call and picks one of three outcomes: run the call, deny it, or pause for your approval. A pause is therefore an expected result.

1. **Check your CLI version.** The command below arrived in version 1.32.0 of the `ant` CLI, also on September 10, 2026.
2. **Attach.** Run `ant beta:sessions connect` to join the session from your terminal and follow it live. For a visual view, pass `--web`, which serves the Claude Console's session viewer locally and opens the session there instead.
3. **Read how calls were judged.** The `agent.tool_use` and `agent.mcp_tool_use` events have an `evaluation` field beside `evaluated_permission`, reporting how each call was evaluated.
4. **Act.** From the attached terminal, allow or deny the waiting call. You can also send the session a message, for example to redirect the work.

**A different kind of session.** The word also appears in the Compliance API, whose local session endpoints cover sessions on users' machines. On September 18, 2026 those endpoints began returning Claude in Chrome transcripts too, marked with the `product_surface` value `claude_in_chrome`. That addition was in beta for Claude Enterprise organizations and uses the existing Compliance Access Key with the `read:compliance_user_data` scope. Approvals for a paused agent go through the Managed Agents steps above.